SciSpace for Claude provides two tools, and its Claude marketplace listing names them `search-papers` and `add-column`. The plugin has two functions that those names echo: searching research papers by topic or research question, and adding AI-generated columns, such as methods used or limitations, to the results to build an evidence table. No other tools appear in the listing.